The monitoring panel for a warranty-claims intake service has one counter that has never moved. It tallies responses whose `stop_reason`, the field that says why Claude stopped generating, equals `schema_enforcement_failed`. The service runs Claude Opus 4.8 with structured outputs, the Claude Platform feature that makes output follow a JSON schema, and the on-call engineer suspects a broken metric.

The metric works. Claude Mythos Preview and all models numbered 5.5 or lower, Opus 4.8 among them, don't return `schema_enforcement_failed`, so the count stays at zero.

A zero doesn't prove that every claim record matches the schema exactly. On these models a string `enum` or `const` value can come back with different capitalization, and that response completes normally, with no error and no special `stop_reason`. The engineer gets a more useful signal by checking such values in the service's own code.